To subscribe to an event in an app built on Zoom's Rivet JavaScript package, a developer pairs an event name with a handler. The call goes through the client's `webEventConsumer` property, and the method on it is named `event`. In the Zoom plugin's Rivet Reference Map, the event subscription shape for `@zoom/rivet` is written this way:

```js
client.webEventConsumer.event(eventName, handler)
```